**`plan` mode and `always_ask` tools (TypeScript Agent SDK)**

In the `plan` permission mode, while auto mode is available and its plan-mode review is on, calls to an `always_ask` tool annotated `readOnlyHint: true` go to the auto mode classifier, which can allow them. Calls to other `always_ask` tools reach the `canUseTool` callback. To send a read-only tool's calls to the callback too, add `destructiveHint: true` alongside the read-only hint:

```typescript
{ annotations: { readOnlyHint: true, destructiveHint: true } }
```

`always_ask` is set in an in-process MCP server's policy list, which requires Agent SDK v0.3.301 and Claude Code v2.1.301 or later.